Grace administers lab machines where students run a Python grading agent. On a freshly imaged machine the agent fails at startup, and she wants a clear setup hint in place of a generic connection failure.

The Python Agent SDK raises `CLINotFoundError` when the Claude Code CLI is not installed or not found. It subclasses `CLIConnectionError`, so its handler must come first for the specific hint to print. Its constructor takes `message`, which defaults to `"Claude Code not found"`, and an optional `cli_path`, the path to the CLI that was not found.

```python
try:
    async for message in query(prompt="Grade the submissions"):
        print(message)
except CLINotFoundError as err:
    print("Claude Code CLI is missing on this machine:", err)
except CLIConnectionError as err:
    print("Could not connect to Claude Code:", err)
```